**Q: Our acquisition has closed and consents are coming in. How do I get those changes into the integration tracker in Anthropic's corporate-legal plugin?**

Use Mode 4 (Update) of the integration-management skill, which belongs to the corporate-legal plugin in Anthropic's claude-for-legal repository. The command is:

```
/corporate-legal:integration-management --update [--deal [code]]
```

Changes reach the post-closing integration tracker in one of two ways. In a manual update, the attorney tells Claude what changed, with a line such as "We got the Salesforce consent. Mark it obtained, assigned to [name], date today." In an upload update, a workstream owner or outside counsel sends a status document, and Claude parses it and updates the tracker from what it describes.